Most tools on the Claude API leave the developer free to run one response's calls concurrently or one by one. Two tools remove that freedom. For them, the calls go in sequence, the first failure ends the run, and every call that never executed receives a `tool_result` with `is_error: true`. Launching their calls concurrently, for example through `asyncio.gather`, does not meet the requirement. The tools in question are the computer use tool and the browser use tool.